Ingrid, a firmware developer at a manufacturer, has had a proxy variable in her shell profile for years. Trying to sign in to Claude Code with `/login`, she reads:

```
<host> is on the declared network <block>, which Claude Code checks over a direct connection, not through an HTTP proxy
```

Her employer runs Claude apps gateway on an address block that administrators declared as internal in the `gatewayInternalNetworks` managed setting. For a gateway on a declared block, Claude Code performs its check over a direct connection. An `HTTPS_PROXY` or `HTTP_PROXY` value that applies to the gateway host gets in the way, so the sign-in fails.

Ingrid makes the fix on her own machine. The message names a `NO_PROXY` entry, and she adds that entry so that traffic to the gateway bypasses the proxy.